**Q: How can I tell which lines have feedback in a document-critique playground?**

Look at the left border of each line. In the document-critique template of the playground plugin (from Anthropic's claude-plugins-official repository), the left document panel displays the full document with line numbers. Any line that has a suggestion, meaning a proposed change awaiting or carrying a reviewer's decision, is marked with a colored left border.

The color shows the suggestion's status. Amber means pending, green means approved, and red with reduced opacity means rejected. The panel is also linked to the list of suggestions on the right: clicking a suggestion card scrolls the document to the relevant line.